To reach the Anthropic-operated Claude API from TypeScript through a Google Cloud project, a developer installs a dedicated package with `npm install @anthropic-ai/google-cloud-sdk`. The platform is Claude Models on Google Cloud (Anthropic managed), and its SDK clients are in beta. A named import from that package supplies the class to construct with `new`, and the class is `AnthropicGoogleCloud`:

```typescript
import { AnthropicGoogleCloud } from "@anthropic-ai/google-cloud-sdk";
const client = new AnthropicGoogleCloud();
```